Wei writes a script that reads recorded Claude conversations out of his team's trace store. It looks up `message["content"]` on each message, as he does with request bodies, and the key isn't there.

The script assumes the wrong format. With `content_mode` set to `content`, the Anthropic Python SDK's OpenTelemetry spans (per-request trace records, in beta) add `gen_ai.system_instructions`, `gen_ai.input.messages` and `gen_ai.output.messages`. All three are JSON strings in the message format of the OpenTelemetry GenAI conventions, not the Messages API format. Each message is `{"role", "parts": [...]}`, and each part has a `type`:

```
gen_ai.input.messages = [{"role":"user","parts":[{"type":"text","content":"Why is the sky blue?"}]}]
gen_ai.system_instructions = [{"type":"text","content":"Answer in one short sentence."}]
```

Wei's script should parse the string as JSON, loop over each message's `parts`, and branch on `type`. Attribute names can change between versions while tracing is in beta.